# Troubleshooting: a pull request didn't start my Claude Code scheduled task

**Applies to:** cloud scheduled tasks in Claude Code (formerly routines, in research preview) with a GitHub trigger, which starts a session when a matching repository event occurs.

**Symptom:** Someone opened, updated, or labeled a pull request and no session appeared. The task's **History** list has no row for the event.

**Why History is empty:** Events skipped for any of the three reasons below are not listed in **History**. The missing row gives no hint about which reason applied, so inspect the pull request itself.

**Check 1: Does the pull request come from a fork?**
Pull requests from forks don't start sessions. If the PR was opened from a fork, that explains the missing run.

**Check 2: Is the pull request a draft?**
Opening a draft or updating one doesn't start a session by default. To have a session start at the moment a draft is marked ready, set the trigger's event to **Ready for review** or to **All pull request events**.

**Check 3: Is the repository public, and who has write access?**
On a public repository, two people need write access: the author of the pull request and the person who caused the event. They can be different people. Suppose a maintainer with write access adds a label to a PR whose author has no write access. No session starts, because only one of the two qualifies. The reverse case, where the author has write access but the person causing the event doesn't, is skipped as well.

**If all three checks pass:** Confirm that the Claude GitHub App is installed on the repository. Running `/web-setup` in the CLI grants access for cloning, but it doesn't install the app or enable webhook delivery.